A webinar producer asks his team's engineer for a custom "silence everyone" button and a "retry joining" button on their events site. The engineer wants to know whether people can press these repeatedly without running into restrictions.

The site embeds meetings with Zoom Meeting SDK Web Client View, the full-page Zoom interface driven by the global `ZoomMtg` object. According to the zoom-meeting-sdk-web-client-view skill in the partner-built Zoom plugin, four `ZoomMtg` methods are rate-limited:

| Method | Limit |
|---|---|
| `join()` | 10 seconds |
| `callOut()` | 10 seconds |
| `mute()` | 1 second |
| `muteAll()` | 5 seconds |

The silence button calls `ZoomMtg.muteAll({ muteAll: true })`, so the 5-second limit applies to it. The retry button calls `join()`, which has a 10-second limit, the same as `callOut()`. Muting a single person with `ZoomMtg.mute({ userId, mute: true })` has the shortest limit, 1 second.